Copying a working curl command from a colleague, Hana swapped in the AWS hostname but kept the line that sends an Anthropic API key. She has AWS access keys and is unsure where they belong.

On Claude Platform on AWS, a call to the Managed Agents Update Deployment endpoint (beta, `POST /v1/deployments/{deployment_id}`), which changes a configured agent deployment, is authenticated by AWS SigV4 request signing. The `Authorization: Bearer $ANTHROPIC_API_KEY` header from the direct Claude API is replaced by two curl options:

```bash
--aws-sigv4 "aws:amz:$AWS_REGION:aws-external-anthropic" \
--user "$AWS_ACCESS_KEY_ID:$AWS_SECRET_ACCESS_KEY"
```

The first option turns on signing and names the region followed by `aws-external-anthropic`. The second supplies the access key ID and secret access key, joined by a colon. Alongside these, the AWS request sends the session token in `x-amz-security-token` and the workspace in `anthropic-workspace-id`.